Imagine an admin who switches off the organization's key at 2:00 p.m. and sees a request to the Claude Platform workspace go through at 2:20 p.m. That result is within the expected window, since as much as an hour can pass before requests start to fail. The delay is how revoking or disabling a customer-managed key (CMEK) works, provided that the key had taken effect on that workspace beforehand. A CMEK lives in the customer's AWS KMS, Google Cloud KMS or Azure Key Vault.